A desktop writing assistant built in Go lets each customer enter their own Claude API key on a settings screen. The key arrives while the program is running, so the credentials in the machine's environment are not the ones the app should use.

This is the kind of case the Anthropic Go SDK's explicit key option serves. `option.WithAPIKey` passes a particular key to the client when it is created:

```go
import (
    "github.com/anthropics/anthropic-sdk-go/v2"
    "github.com/anthropics/anthropic-sdk-go/v2/option"
)

client := anthropic.NewClient(
    option.WithAPIKey("your-api-key"),
)
```

In the app, the value read from the settings screen replaces the placeholder `"your-api-key"`. The option is meant only for situations where a specific key must be injected. When no such need exists, as in local development, `anthropic.NewClient()` with no arguments is preferred; it resolves `ANTHROPIC_API_KEY`, `ANTHROPIC_AUTH_TOKEN`, or an `ant auth login` profile from the environment.